Supporting evidence, contradicting evidence and strength each get a column when the elements of a civil claim are charted, as in this example row:

```markdown
| [#] | Element | Evidence supporting (pin-cited) | Evidence contradicting | Strength | State | Verified |
|---|---|---|---|---|---|---|
| 1 | Existence of a contract | [Ex. 3, MSA § 1; Smith Dep. 22:4–14] | none | strong | supported | ☐ |
```

A patent chart instead uses Element (verbatim), Accused feature, Evidence (pin-cited) and Mapping. Both layouts open with a number column and close with State and Verified. They are the example tables for the civil and patent modes of the `/claim-chart` skill in Anthropic's claude-for-legal repository.